Every client call ends the same way for Hannah, an account manager at a design agency: she owes the client a recap email and her director a note on where the project stands. She would like to write both in one place, without switching between her meeting notes and a drafting window.

The Spinach AI plugin, listed in the Claude marketplace, is described as supporting this kind of writing. It connects Claude to a user's Spinach AI meeting history, and its listing says users can use that meeting context to draft follow-up emails, project updates and strategy documents without leaving the chat. Once Hannah has selected "Add to Claude" on the listing, she could ask Claude for a follow-up email based on the call, and then for a project update in the same conversation. A strategy document is the third type of draft the listing names.